**A Converse integration can't use pausable requests**

A team calling Claude on Amazon Bedrock (bedrock-runtime) through Converse has to use InvokeModel to get pause and resume, since InvokeModel is the only route there. In AWS GovCloud that change doesn't help: neither bedrock-runtime nor Amazon Bedrock offers the capability in GovCloud. The remaining platforms that have it are the Claude API, Claude Platform on AWS, Microsoft Foundry, and Claude Models on Google Cloud in both Anthropic managed and Google managed forms. On all of them the feature, Resumable Messages, is in beta.